**Diagnosing a refused IAM grant to Anthropic's service account**

A grant that will not go through while preparing a Google Cloud KMS key for Claude's customer-managed encryption keys (CMEK) may trace back to a constraint set by the Google Cloud organization. The remedies are to exempt the project or to contact Anthropic for its Cloud Identity customer ID and allow that ID. The constraint to look for is domain restricted sharing, identified as `constraints/iam.allowedPolicyMemberDomains`.